The `/demand-draft` skill in Anthropic's litigation-legal plugin sets two requirements for the Re: line, the subject line of the demand letter it drafts. The line must be concise, and it must not reveal privileged strategy. In the .docx letter the skill produces, the Re: line sits between the recipient address block and the salutation.